**Order of Delete file and Delete chat, shared files, and 404s**

*I have the `claude_file_` IDs saved from a Claude Enterprise chat. Must I delete the files before the chat? And will the Compliance API refuse if a file is shared somewhere else?*

Either order works. With the IDs already collected, you can pass each one to Delete file before or after the chat is deleted. Sharing does not protect a file: Delete file deletes it even when another chat or project uses it, and the delete is permanent. If a file has already been deleted, Delete file returns 404. You may meet that response when you delete the chat first, because in the unified Claude experience almost all files that Claude gives a user are deleted with the chat.